**Procurement bought it, engineering can't see it**

At a seed distributor, purchases go through a procurement officer, and infrastructure goes through an engineer named Tomas. The officer subscribed to Claude in Google Cloud Marketplace for a planting-advice chatbot. Tomas then ran the following under his own login and was told that the second service couldn't be found:

```bash
gcloud services enable claude.googleapis.com \
  anthropic-managed-claude.cloudpartnerservices.goog \
  --project=my-project-id
```

He has checked the spelling three times, and it is correct.

This is a known setup problem with Claude Models on Google Cloud (Anthropic managed). When `gcloud services enable` can't find `anthropic-managed-claude.cloudpartnerservices.goog`, the fix is to run the command as the account that completed the Marketplace purchase, which here is the procurement officer's. The alternative is to contact the company's Anthropic account representative.